**Looking for a finance-only or developer-only admin**

Priya is setting up Claude for Government for a public library system. She wants her accountant to have a billing-only login and her two programmers to have a developer login, and she can't find either option.

They don't exist. A Claude for Government organization has exactly three roles, with no extras such as Billing or Developer:

- **User**: can use the Claude products but has no admin access.
- **Owner**: can open the organization admin portal and manage the organization's users, seats and settings.
- **Primary Owner**: can do everything an Owner can, and can also grant or remove the Primary Owner role and change a Primary Owner's seat tier.

Priya should make the programmers Users if they only need Claude, and reserve Owner for people who need to manage accounts, seats or settings.